**Q:** New to this. After I deploy the managed settings for Claude for Government, what should the Claude Code login actually look like?

**A:** You should see exactly one sign-in option: the **Cloud gateway** screen, showing your agency's Claude for Government gateway address. To check it, open a terminal as a user who has not signed in and start the command-line tool:

```bash
claude
```

A user who has run Claude Code on that device before should type `/login` at the Claude Code prompt to reach the sign-in. Confirm that the address on the screen is your gateway address and that no other choice appears. Seeing claude.ai and Claude Console options instead likely means the managed settings did not reach Claude Code. Claude Code in Claude for Government is in early access.